# Deleting a Pending Organization Invite with the Claude API

An invitation to join an organization is represented in the Claude API as an object called an Invite. Each Invite has its own ID, and a pending Invite can be removed with the Delete Invite endpoint.

The endpoint uses the HTTP `DELETE` method on this path:

```
DELETE /v1/organizations/invites/{invite_id}
```

The segment in braces is the endpoint's single path parameter. `invite_id` is a string, and it holds the ID of the Invite that should be deleted. To remove the Invite whose ID is `invite_015gWxCN9Hfg2QhZwTK7Mdeu`, a client sends `DELETE` to `/v1/organizations/invites/invite_015gWxCN9Hfg2QhZwTK7Mdeu`.

A request may also carry an `anthropic-version` header. This header is a string and is optional for Delete Invite. One value that can be sent is `2026-10-21`.

When the deletion succeeds, the Claude API answers with a small object that has three fields. The `type` field names the kind of deleted object, and for Invites it is always `"invite_deleted"`. The other two fields, `invite_id` and `id`, are strings. They never differ in value, but they differ in status: `id` is deprecated, and `invite_id` is the field that code should read.